JAKALA's model evaluation, described in Anthropic's case study, tested leading frontier models on representative workloads before the company chose Claude. The workloads were documents and prompts running up to 200,000 tokens, multi-step agents that had to call JAKALA's internal APIs, and synthesis work demanding tone, factual accuracy, and auditability at once. Each candidate was graded on factual reliability, instruction-following across long agentic chains, latency and cost per task, and "safe failure," meaning whether the model would admit uncertainty rather than fabricate an answer.